# Plugins in Claude for Government: questions and answers

**How does an administrator give members a plugin?**
Upload the plugin package under **Plugins**, in the Integrations category of the admin portal's **Config** page. Packages uploaded there are delivered to members in Claude Desktop. The default is none.

**Can members get plugins without an administrator's upload?**
Two switches allow it, and both are off by default. **Let members add plugin marketplaces** lets members add marketplaces and install plugins from them. **Let members add their own plugins** lets them upload plugin files or ask Claude to create a plugin. Each applies to Claude Code and to Claude Desktop 1.37937.0 or later.

**What happens to earlier additions while the switches are off?**
The outcomes differ. Marketplaces that members added before are hidden, provided that Claude Desktop is 2.16120.0 or later. Plugins that members uploaded or created before remain installed.

**How do the switches affect Claude Code?**
They narrow **Plugin sources**, the Claude Code setting that picks which marketplaces members can install plugins from, when its value is **Any source**. With the marketplace switch off, members install only from marketplaces that the **Approved plugin sources** list allows. With the own-plugins switch off, they cannot add their own marketplace from a file or folder on their machine.

**Will a connector inside a plugin connect automatically?**
No. In Claude Desktop 2.2553.0 or later, **Member-added connectors** on the **Connectors** card governs connectors delivered inside plugins, once the agency has the **Claude Code** section on the **Config** page. Such a connector can connect only under **Any connector** or when it is listed under **Only these**, and in Chat and Cowork that listing is by server URL.